**Q: What will Claude tell me after it posts payroll to my books?**

The payroll-prep skill in Anthropic's small-business plugin calls for a plain report covering three things: what was posted, how much went to jobs versus unallocated labor, and whether the entry balances and matches the payroll provider's debit. Its Books Sync reference gives this example, which happens to use QuickBooks as the ledger and Gusto as the provider:

> Posted to QuickBooks, March 20: USD 9,840 wages, USD 812 employer taxes, USD 10,652 cash.
> USD 7,210 allocated across four jobs, USD 2,630 unallocated.
> Entry balances and matches the Gusto debit.

If any of the three fails to line up, Claude is to state it openly rather than smooth it over.